"What should the instructions for the translating agents even look like?" asks a software architect at a game studio, staring at an empty document ahead of a port to a new language.

In Anthropic's code migration process for Claude Code, described in a July 16, 2026 article, that document is the rulebook, and its shape depends on architectural decisions made at the start. The chief one is whether the new code keeps the old structure or is completely redesigned.

If the structure stays, as in Jarred Sumner's Zig-to-Rust migration of Bun, the rulebook is primarily lookup tables that translate types and idioms between the languages. It points to the gap inventory, the list of places needing refactoring, for harder-to-translate components. If the code is redesigned, as in Mike Krieger's Python-to-TypeScript port, the rulebook is a design document.